Priya is building an internal dashboard that lists every file her coding agent saves. Her current trick is to run a separate diff after each save and guess whether the file was new.

The TypeScript Agent SDK (`@anthropic-ai/claude-agent-sdk`) already reports this. Its `Write` tool returns a `FileWriteOutput`, and `type` says `"create"` or `"update"`. The path and text are in `filePath` and `content`, the diff hunks in `structuredPatch`, and the earlier text in `originalFile`, which can be null. Both `gitDiff` and `userModified` are optional, so Priya checks for them before rendering.

```typescript
type FileWriteOutput = {
  type: "create" | "update";
  filePath: string;
  content: string;
  structuredPatch: Array<{
    oldStart: number;
    oldLines: number;
    newStart: number;
    newLines: number;
    lines: string[];
  }>;
  originalFile: string | null;
  gitDiff?: {
    filename: string;
    status: "modified" | "added";
    additions: number;
    deletions: number;
    changes: number;
    patch: string;
    repository?: string | null;
  };
  userModified?: boolean;
};
```